**"Fix it and upgrade the project" sounds nice in theory, but what does it look like in practice? Does Anthropic's Bio-Research plugin give a concrete case?**

It does. The plugin's Adversity Response Planning skill works through a situation in which a researcher's cell type can't be isolated. The fix is to develop a new isolation method. The upgrade goes a step further and makes that method work for a whole class of cell types. According to the skill, the result is a better project, namely a technology paper, in addition to the original biology.